A QA tester reading logs from a language-exchange app sees a video quality reported as the number 3 and has no idea what resolution that means. She also wants to know which level the developers should normally pick.

The app uses the Zoom Video SDK for Web, where quality levels are defined by the `VideoQuality` enum, a set of named constants imported from `@zoom/videosdk`:

```javascript
import { VideoQuality } from '@zoom/videosdk';

VideoQuality.Video_90P   // 0
VideoQuality.Video_180P  // 1
VideoQuality.Video_360P  // 2
VideoQuality.Video_720P  // 3
VideoQuality.Video_1080P // 4
```

The 3 in her log is therefore `Video_720P`. The values run from 0 for 90p to 4 for 1080p, and `stream.getVideoMaxQuality()` returns one of them. The reference in the partner-built Zoom plugin recommends `Video_360P`, value 2, for most cases. Developers pass a member as the second argument to `stream.attachVideo()`.